For three weeks, nobody labeled the new claude.ai project of a brewery's packaging team. A developer finally gives it the right cost code, reruns the month's spend report, and finds those three weeks still sitting under no code at all.

The report is behaving as designed. In Usage and Cost Analytics API reports by project tag, a Claude Enterprise beta feature (header `analytics-usage-cost-2026-08-24`), usage counts toward the value that its project had when the usage occurred. A project tag is a label on a project with a key such as `cost_code` and a value such as `CC-4410`. Setting, changing or removing one doesn't move earlier usage.

The three untagged weeks therefore keep a `null` value, and only usage from the moment of tagging counts toward the code. Grouping by `claude_project_id` as well shows which project that `null` spend came from.